Before building a full bot that posts used-car listings, a Python developer wants the smallest possible smoke test: ask Claude to open one web page through the browser driver she wrote, using her own loop.

Anthropic's example of a manual loop for the browser toolset, which is in beta in the Python and TypeScript SDKs, sends its request through the beta Messages API on `client.beta.messages`:

```python
from anthropic import Anthropic

client = Anthropic()
messages = [{"role": "user", "content": "Open example.com"}]
response = client.beta.messages.create(
    model="claude-opus-5-6",
    max_tokens=1024,
    tools=[browser],
    messages=messages,
)
```

`browser` is an instance of her subclass of `BetaAbstractBrowserToolset20260801`, and Python passes the object itself in `tools`. The model `claude-opus-5-6` is one of those that the toolsets support. The conversation opens with a single user message, "Open example.com". In the full loop, this `create` call repeats on every turn with the growing `messages` list.